An online language school now sorts student tickets with Claude. The founder cares less about queues than about outcomes: do students get their problem solved in one exchange, and how long does the whole thing take?

Two success criteria answer those questions, and both can be useful whether or not a large language model does the routing. First-contact resolution rate is the percentage of tickets resolved during the first interaction with the customer. Industry benchmarks typically run from 70 to 75 percent, and top performers reach 80 percent or higher. Higher rates indicate efficient routing and well-prepared teams.

Average handling time is how long a ticket takes to resolve from start to finish, which efficient routing can cut significantly. Benchmarks vary widely by industry and complexity, but many organizations aim for under 24 hours on non-critical issues, such as a rescheduled lesson.